A student teacher has her mentor's fourth-grade lesson saved as a file and a second lesson bookmarked on a website. She wants tiered versions of both and is curious what Claude will check before it starts adapting anything.

Anthropic's `k12-lesson-differentiation` skill, in the k12-teacher-skills repository, sets the same order for both cases in its English language arts (ELA) reference. For an upload (Scenario B), Claude is told to read the file first. For a link (Scenario B2), it is told to fetch the URL and read the content first.

After reading, Claude is to confirm these details:

- the grade level
- the ELA strand, meaning reading, writing, or combined
- the standard
- the learning objective
- the lesson structure
- the text or texts used, if present

The link case confirms them "exactly as in Scenario B".